**When is KitScout's find-agent-tools skill supposed to come into play? I take it that it also applies if I've already found a tool online and just want to install it.**

That's right, and it is one of three situations in the skill's description. The `find-agent-tools` skill belongs to the KitScout plugin on the Claude Marketplace. It is meant for use, first, when the user asks which tool, MCP server, Agent Skill or Claude Code plugin to use for a product or task. The second case is a user who wants to connect an app to their agent. The third is yours: the user is about to install a tool found on the web.